**Go/no-go review: three services and the switch to `claude-opus-5-5`**

The case for switching is price. Claude Opus 5.5 launched on September 22, 2026 at $4 / $20 USD per MTok (million tokens), where Claude Opus 5 was $5 / $25 USD. Each service was checked against the request rules that came with that launch.

**Service A: ticket classifier, Claude API. No-go.** It sends:

```json
"thinking": {"type": "disabled"}
```

Claude Opus 5.5 answered this with a 400 error, and changing the type to `"enabled"` produced the same error. The team must remove the `thinking` field and use the effort parameter to control thinking depth.

**Service B: invoice extractor, Claude API. No-go.** It forces a call with `tool_choice` type `tool`. That type and `any` both returned a 400 error on Claude Opus 5.5, matching Claude Fable 5.1. The fix is `tool_choice` type `auto` combined with strict tool use.

**Service C: desktop automation with computer use, two deployments. Split decision.** Both deployments send the `computer_20251124` tool, omit `thinking`, and use `auto`.

- The Amazon Bedrock deployment is a go, because `computer_20251124` kept working there.
- The deployment on Claude Models on Google Cloud (Google managed) is a no-go. That platform required the `computer_toolset_20260801` toolset for Claude Opus 5.5 and returned a 400 error for the earlier tool. The Claude API had the same requirement, so moving the deployment there wouldn't avoid the change.

**Actions.** Switch Service C on Amazon Bedrock first. Review A, B, and the Google Cloud deployment again once their request changes are merged.